A developer who wants a second opinion on the current change can get an independent AI review on demand from a Claude marketplace plugin. That review covers quality, security and the question of whether the code matches its stated intent. In the Verity by Codacy plugin, the component that runs it is named `analyze`.